# How to make a first call to the Get Messages Usage Report endpoint

Get Messages Usage Report returns an organization's Messages API usage, aggregated into time buckets. It belongs to the legacy Usage and Cost API, so these steps suit an integration that already depends on it. A new integration should call `GET /v1/organizations/analytics/usage` in the Usage and Cost Analytics API instead.

**1. Use the right address.** On the Claude API, the endpoint is a GET request to `https://api.anthropic.com/v1/organizations/usage_report/messages`.

**2. Set two headers.** The header `Authorization: Bearer $ANTHROPIC_API_KEY` authenticates the request, and `anthropic-version: 2026-10-21` sets the API version.

**3. Choose a start time.** The `starting_at` query parameter takes an RFC 3339 timestamp such as `2024-10-30T23:58:27.427722Z`. Buckets that start on or after that moment are returned. Because the endpoint is a GET that reads query parameters, curl needs `-G` together with `-d` to send the value.

**4. Run the request.**

```bash
curl -G https://api.anthropic.com/v1/organizations/usage_report/messages \
    -H 'anthropic-version: 2026-10-21' \
    -H "Authorization: Bearer $ANTHROPIC_API_KEY" \
    -d 'starting_at=2024-10-30T23:58:27.427722Z'
```

**5. Check the result.** A 200 response is a JSON object with three fields at its top level. The `data` field is an array of time buckets, `has_more` is a boolean that says whether more results exist, and `next_page` is a cursor string that becomes `null` when `has_more` is false.